A method signature change is among the common breaking changes listed in the Meeting SDK Linux scenarios guide of the partner-built Zoom plugin (anthropics/knowledge-work-plugins). In the guide's example, a subscription call gains a second argument from one SDK version to another:

```
subscribe(user_id) → subscribe(user_id, type)
```

The mitigation that the guide pairs with this kind of change is to check return codes.